**Q: Where does the compaction block go when I send a conversation back to the Claude Messages API? And should I keep the older ones for history?**

It goes at the very start, and you send only one. In a `POST /v1/messages` request, the `compaction` block has to be the first block of the conversation and must not be in a `system` message. Breaking either rule produces HTTP 400 with the code `compaction_block_misplaced`.

Drop the older blocks. If `messages` holds more than one `compaction` block with content, the API responds with HTTP 400 and `compaction_block_ambiguous`. The block to send is the one that the conversation returned last. Both codes are reported in `error.details.error_code` in the response body.